"ALL IN on AI" is a strategy that Quantium, the data analytics and AI consulting company, launched as a company-wide commitment to put AI at the center of everything it does. Anthropic's case study on Quantium's use of Claude explains that the strategy reaches beyond building AI into products and solutions. It also means that every team member uses AI daily, that staff are trained to get the most out of AI, and that the company sets clear goals for AI adoption.